Under `limited` networking, `allowed_hosts` governs the web tools of Claude Managed Agents in two ways. A `web_fetch` call for a URL on a host that the list does not match returns an error result. A `web_search` call omits results that come from unmatched hosts. The list is not exclusive to the web tools: any host added to `allowed_hosts` so that `web_search` or `web_fetch` can use it becomes open to the sandbox as well.